An illustrator, Marek, believes that someone who uses Claude is copying his work without permission. So far he has only posted a complaint on social media, and he doesn't know whether Anthropic will ever see it.

The Claude Help Center (support.claude.com) describes how to raise the matter with Anthropic. In its "Privacy and legal" collection, the article "I think a user is infringing my copyright or other intellectual property. How do I report it?" explains how to report a user who may be infringing copyright or other intellectual property, which is Marek's case. A second article in the same collection, "Reporting, Blocking, and Removing Content from Claude", deals with how to report, block and remove content from Claude. Marek would begin with the first article for the suspected infringement and turn to the second if his concern is a piece of content.